On his first week as a quality technician, a new hire is handed a bin of rejected brackets and told to write them up. He does not know what the write-up has to contain. The NCR contract in Anthropic's claude-for-manufacturing plugin gives the outline. It defines a nonconformance report (NCR) as the formal record that something did not meet its requirement, and says the report exists to answer four questions. First, what was found, measured where possible. Second, against which requirement: the dimension, spec, standard clause or customer requirement violated. Third, how many parts are affected, which is rarely only the one somebody found. Fourth, where those parts physically are, which the contract calls containment: five different places, each with a different action and a different urgency. His report on the brackets needs an answer to all four.